The Datadog team, builders of the specification-driven Temper kernel, asks whether a system's control logic is explicit or scattered across the codebase. Its recommendation is to make that logic explicit by pulling the state machine out of routes, service methods and background jobs and turning it into data. The resulting form is a transition table that an agent can read, modify and hot-reload under policy.